**Which Claude Code setting changes the prompt area the way you want?**

Four settings shape what happens in and around the Claude Code input box. Each fits a different need.

*You want vim keys while writing prompts.* Set `editorMode`, which chooses the key binding mode for the input prompt. The default, `"normal"`, gives standard key bindings, and `"vim"` gives vim-style editing with NORMAL, INSERT and VISUAL modes. The **Editor mode** row in `/config` writes the choice to user settings, and any settings file can hold it.

*Text between colons keeps turning into emoji.* Set `emojiCompletionEnabled` to `false`. While it is `true`, the default, typing `:` plus a shortcode shows emoji suggestions, and a completed shortcode such as `:heart:` is replaced with its emoji. One switch controls both behaviors, and it works in any settings file.

```json
{
  "editorMode": "vim",
  "emojiCompletionEnabled": false
}
```

*Path completion after `@` doesn't suit a large monorepo.* Use `fileSuggestion` to run your own command for those suggestions. Left unset, Claude Code relies on its built-in suggestion, which traverses the filesystem quickly, but a big repository may be better served by project-specific indexing such as a pre-built file index. Under the status line and file suggestion gates, Claude Code turns the command off or runs only a managed value, skipping yours without warning.

*You keep copying review or ticket IDs into a browser.* Configure `footerLinksRegexes` in user or managed settings. It adds clickable badges to the footer under the input box when a regex matches Claude's responses or tool results, file contents and fetched pages included, which turns IDs printed by project CLIs into session links.